"A profile built from a forced fit is worse than a sparse profile built from what's actually true." That reasoning governs how Anthropic's litigation-legal plugin sets up a lawyer in maritime, military justice, tribal court, international arbitration or another field that its standard options assume away. The user explains what they do, who for, in which jurisdictions and forums, and what the work looks like. The practice profile is then built from that account, with each template field flagged as filled, adapted or left empty. The instruction belongs to the cold-start-interview skill in anthropics/claude-for-legal.